Sunday afternoon is Ivo's only free time for his side project, a birdwatching log that will ask Claude to tidy up field notes. He has chatted with Claude in a browser for months, and he wants to know what to arrange before his script makes its first request.

Calling the Claude API takes a Claude Console account and an API key from platform.claude.com. Credit is the other item to sort out ahead of time. Ivo's steps are:

1. Have a Claude Console account.
2. Get an API key from platform.claude.com.
3. Before the first API call, check for credit on the Billing page in the Claude Console.
4. If there is none, add credit on that same Billing page.

With those in place, he can send his first request using `messages.create` in Anthropic's Python or TypeScript SDK.